**Q: I've always assumed that with legacy memory I have to wait a day before Claude picks up something new about me. Is there no faster way?**

There is. In Claude's legacy memory experience, which a small number of Team and Enterprise organizations still use, the automatic synthesis of your chat history runs every 24 hours, but edits you request in a chat don't wait for it.

Tell Claude in the chat what you'd like it to remember, for example that you prefer short status updates in bullet points. Claude updates your memory summary without you leaving the conversation, and the edit applies immediately to your next conversation.